LILT is a plugin in the Claude marketplace. Its listing carries the tagline "High-quality translation with human verification." The listing page, at claude.com/marketplace/plugins/lilt, includes an "Add to Claude" link, which is how a user adds the plugin to Claude. LILT describes two routes for submitted content: translation by customized AI and human-verified translation.